**Q: How does Replit think about the split between the AI model and its own product? Which one matters for letting beginners build software?**

Michele Catasta, President and Head of AI at Replit, explained it with a car analogy in Anthropic's Replit case study. "We need a high IQ level in our agent," he said. "Models are like the car engine, and we're building the entire car around it ourselves." In that picture Claude is the engine, and Replit builds everything else that makes up the product. On the question of opening software creation to newcomers, Catasta put the weight on the model: "To remove the barrier of entry to coding, the power of the model is what makes the difference."